# Configuration review: memory controls for Claude Desktop on 3P

An administrator submitted a configuration for Claude Desktop on third-party (3P), the mode that uses the organization's own inference provider. There are two user groups. Group A should have no memory, meaning the Markdown notes that Claude keeps about a user. Group B keeps memory with tighter controls.

**Group A, proposed `disabledBuiltinTools` entry:**

```
mcp__*
```

*Comment 1: this won't turn memory off.* Only `mcp__memory` or `mcp__memory__*` counts, and a wider wildcard doesn't. Use:

```
mcp__memory
```

Devices need Claude Desktop 19.9903.0 or later, because earlier versions leave memory on.

**Group B, existing `disabledBuiltinTools` entry, added to block an MCP server named `memory`:**

```
mcp__memory__*
```

*Comment 2: this entry has a side effect.* Both accepted entries block an MCP server called `memory` and also disable Claude's memory. Group B loses memory when its devices update.

*Comment 3: deletions have no prompt yet.* In Claude Desktop 20.12914.0 or later, a user can ask Claude in a task or chat to forget something, and Claude can delete the note that holds it, with no way to restore it. The draft sets only `Write` to `"ask"` in `builtinToolPolicy`. An approval prompt appears only when both `Write` and `Edit` are `"ask"`. Scheduled tasks are unaffected, since Claude can't delete notes there.

*Comment 4: decide on instruction changes.* From Claude Desktop 20.10192.0, users can ask Claude in a task or chat to change their **Instructions for Claude** text, except in a HIPAA-ready organization on the Enterprise Admin Console. The change appears on a card and is saved only when the user clicks **Apply**. To remove this ability, add another `disabledBuiltinTools` entry:

```
mcp__cowork__propose_setting_change
```